**Q: Does the technology workstream in Anthropic's dd-checklist skill go beyond code and architecture? I seem to recall data privacy being in there.**

It does, and data privacy compliance is one of its items, with GDPR, CCPA and SOC2 named. The `dd-checklist` skill in the private-equity plugin of anthropics/financial-services calls this workstream IT / Technology Due Diligence and applies it to tech-enabled businesses.

The full list has six entries:

- Technology stack and architecture
- Technical debt assessment
- Cybersecurity posture
- Data privacy compliance (GDPR, CCPA, SOC2)
- Product roadmap and R&D spend
- Scalability assessment